At a ski resort, a Claude agent writes the morning snow report as a file, and a Go service posts it to the lift-station screens. On some days the service looks for the report the moment the agent stops working, finds nothing, and leaves yesterday's conditions on display.

The cause is timing in Claude Managed Agents. Once a session (one agent run) goes idle, its output files can take a few seconds to appear in the file list. An absent file calls for another listing. With the Anthropic Go SDK:

```go
found := false
for attempt := 0; attempt < 5 && !found; attempt++ {
    files := client.Beta.Files.ListAutoPaging(ctx, anthropic.BetaFileListParams{
        ScopeID: anthropic.String(session.ID),
        Betas:   []anthropic.AnthropicBeta{anthropic.AnthropicBetaManagedAgents2026_04_01},
    })
    for files.Next() {
        if files.Current().Filename == "snow-report.txt" {
            found = true
        }
    }
    if err := files.Err(); err != nil {
        panic(err)
    }
    if !found {
        time.Sleep(2 * time.Second)
    }
}
```

The five attempts and the two-second pause are the resort's own choices.